A selection set, in an eval-driven search over Claude prompts, models or effort, is the data split whose score picks the winner of each round. It is not a holdout, even when a guide labels it "test". Selections made on the data that chose them overstate the win, so the headline number comes from confirm runs that are pre-registered, meaning fixed in advance. Expect train-to-holdout shrinkage: the confirmed gain is likely to be smaller than the one seen during selection.